A text box on a florist's admin page collects instructions such as "Write care cards for the spring bouquets". The developer holds that sentence in a PHP string, has an agent session ready, and needs to know what shape the agent's side expects.

Claude Managed Agents receives such input as a `user.message` event. In the PHP SDK the event is an array with two keys: `type`, set to `'user.message'`, and `content`, which is a list of blocks. A text block has `'type' => 'text'` and a `text` value.

```php
$client->beta->sessions->events->send(
    $session->id,
    events: [
        [
            'type' => 'user.message',
            'content' => [['type' => 'text', 'text' => 'Write care cards for the spring bouquets']],
        ],
    ],
);
```

The double brackets matter: the outer pair is the list and the inner pair is the single block. If the page is to show the reply live, open the session's event stream before sending, because it delivers only events that occur after it opens.